Some strings cannot travel as plain ASCII header values: those that begin or end with a space, begin with a tab, or contain a newline, a carriage return or non-ASCII characters. When such a string is an MCP (Model Context Protocol) tool parameter bound for an `Mcp-Param-{Name}` header, it is Base64-encoded. So `"日本語"` is sent as `Mcp-Param-Text: =?base64?5pel5pys6Kqe?=` and `" us-west1"` as `Mcp-Param-Region: =?base64?IHVzLXdlc3Qx?=`. SEP-2243 (Streamable HTTP transport, created 2026-02-04, Final and without later protocol changes) defines this `=?base64?{value}?=` wrapper, which does not keep the value confidential.